**How do I look up one specific person's membership in a Workspace with the Claude API?**

I have a Workspace and a user, and I just want the record for that one user in that Workspace. Which endpoint do I call?

**Answer:** Use Get Workspace Member, which is documented among the beta organization endpoints of the Claude API. It retrieves a single member of a Workspace with an HTTP GET request:

```
GET /v1/organizations/workspaces/{workspace_id}/members/{user_id}
```

Replace `{workspace_id}` with the ID of the Workspace and `{user_id}` with the ID of the User you want to look up. Against the host `https://api.anthropic.com`, a successful request returns a `BetaWorkspaceMember` object for that one member.